**Server-to-Server OAuth and the `me` keyword**

Zoom Server-to-Server (S2S) OAuth apps do not support `me`, the keyword that can substitute for a `userId` or `accountId` in Zoom REST API paths. The Zoom Plugin's API Architecture reference states that these apps must not use it and must instead place an actual `userId` or email address in the path:

```bash
GET /v2/users/abc123def
GET /v2/users/john@example.com
GET /v2/users/john@example.com/meetings
```